**Selecting the skills and plugins an SDK session loads**

Extending an agent with skills and loading plugins are configured through different fields in the Claude Agent SDK. The choice of which plugins load belongs to the `plugins` option, whereas the choice of which skills load belongs to the `skills` option. Code in Python and code in TypeScript use these two names unchanged, placing them in the options object given to `query()`.